A developer is building a service that upgrades dependencies in customers' code projects. Her Claude agent has to install libraries and reach the tool servers she connects, yet she wants its network access kept narrow.

Claude Managed Agents offers limited networking for cloud environments, where an environment is the cloud configuration created with `client.Beta.Environments.New`. In the Anthropic Go SDK, the setting is the `Networking` field of `BetaCloudConfigParams`. Choosing the `OfLimited` variant exposes two switches: `AllowPackageManagers` permits package managers, and `AllowMCPServers` permits MCP (Model Context Protocol) servers.

```go
config := anthropic.BetaEnvironmentNewParamsConfigUnion{
    OfCloud: &anthropic.BetaCloudConfigParams{
        Networking: anthropic.BetaCloudConfigParamsNetworkingUnion{
            OfLimited: &anthropic.BetaLimitedNetworkParams{
                AllowPackageManagers: anthropic.Bool(true),
                AllowMCPServers:      anthropic.Bool(true),
            },
        },
    },
}
```

Both values are wrapped with the `anthropic.Bool` helper. She passes `config` as the `Config` field of `anthropic.BetaEnvironmentNewParams` when creating the environment, which allows both kinds of access that her upgrade jobs need.